# Margin Notes: Correcting a Draft Tutorial on Agent Skills

A colleague drafted a Python tutorial on Agent Skills, the folders of instructions, scripts, and resources that extend Claude through the Messages API. The draft's code is sound:

```python
client = anthropic.Anthropic()

response = client.messages.create(
    model="claude-opus-5-6",
    max_tokens=4096,
    container={
        "skills": [{"type": "anthropic", "skill_id": "pptx", "version": "latest"}]
    },
    messages=[
        {"role": "user", "content": "Create a presentation about renewable energy"}
    ],
    tools=[{"type": "code_execution_20250825", "name": "code_execution"}],
)
```

The surrounding prose needs four fixes.

**Draft:** "All three keys in the Skill entry are required."
**Fix:** Only `type` and `skill_id` are required. `version` is optional and exists for pinning a specific version.

**Draft:** "`latest` is the only version value for Anthropic's Skills."
**Fix:** A pre-built Skill also takes a date-based version such as `20251013`.

**Draft:** "`skills` is written as a list, but it holds a single entry."
**Fix:** One request can include as many as 20 Skills. Besides `pptx`, the short names for `type: "anthropic"` are `xlsx`, `docx`, and `pdf`.

**Draft:** "Custom Skills use a different kind of request, covered in part two."
**Fix:** A custom Skill, one that a developer uploads, goes into the very same `container` structure. It needs code execution just as `pptx` does and runs in the same execution environment. The two kinds differ only in where they originate and how they are managed, so part two should cover management and reuse this request shape.